Each HTTP error status from the Claude API is paired with one error type string. In the 4xx range, status 400 carries `invalid_request_error`, 401 carries `authentication_error`, 402 carries `billing_error`, 403 carries `permission_error`, 404 carries `not_found_error`, 413 carries `request_too_large` and 429 carries `rate_limit_error`. The 5xx range has two entries: 500 comes with `api_error`, and 529 comes with `overloaded_error`. The type string appears in the `type` field of the `error` object in the response body.